Before any skills, agents, or hooks are copied out of a project's `.claude/` directory into a Claude Code plugin, they need a destination and a file that gives the plugin its name. The destination is a new directory beside `.claude/`, created from the project root with `mkdir -p my-plugin/.claude-plugin`. The naming file holds content such as this:

```json
{
  "name": "my-plugin",
  "description": "Migrated from standalone configuration",
  "version": "1.0.0"
}
```

That file is the plugin's manifest, and it is saved as `my-plugin/.claude-plugin/plugin.json`.